**Counting Claude API requests for a chunked legal summary (Python)**

How many requests does it take to summarize a 300,000-character agreement in 20,000-character chunks? Sixteen: fifteen calls, one for each chunk, and a closing `client.messages.create` call that receives all fifteen partial summaries. In Anthropic's Python example, `chunk_text(text)` supplies the pieces and `summarize_document()` sends each one to Claude. The function that coordinates both stages is `summarize_long_document(text, details_to_extract, model="claude-opus-5-6", max_tokens=16000)`, which uses Claude Opus 5.6 unless another model is passed. With the extracted text in `document_text` and the points of interest in `details_to_extract`, the call looks like this:

```python
long_summary = summarize_long_document(document_text, details_to_extract)
print(long_summary)
```